Sketching the setup for a ferry-timetable app, a developer draws two arrows to GitHub: one for the code that the agent works on, and one for the GitHub tools that it calls. She assumes that a single setting covers both. Claude Managed Agents (beta) configures them separately. The GitHub MCP server, an external tool server declared on the agent without auth, gets its credential from a vault (a credential store) passed in `vaultIDs`. The mounted repository has its own `authorization_token` on its resource entry. In PHP:

```php
$session = $client->beta->sessions->create(
    agent: $agent->id,
    environmentID: $environment->id,
    asyncTools: ['type' => 'enabled'],
    vaultIDs: [$vault->id], // GitHub MCP credential
    resources: [
        [
            'type' => 'github_repository',
            'url' => 'https://github.com/org/repo',
            'mount_path' => '/workspace/repo',
            'authorization_token' => 'ghp_your_github_token', // the mount's token
        ],
    ],
);
```

Both arrows end in the same `sessions->create` call, under different arguments.